# How to set up the assistant-ui × Claude Managed Agents quickstart

The `managed-agents/assistant-ui` quickstart in the anthropics/claude-quickstarts repository is a chat-based spreadsheet analyst, with assistant-ui as the frontend and one Managed Agents session per conversation as the backend.

1. **Check prerequisites.** You need Node 22 or later (`node --version`) and an Anthropic account with Managed Agents access.
2. **Install.** Run `npm install`. The project's `.npmrc` pins the public npm registry so that a machine-wide mirror config doesn't get in the way of `@assistant-ui`.
3. **Authenticate.** Run `ant auth login` once, since the SDK and the CLI share that login. Alternatively, export `ANTHROPIC_API_KEY` and also put it in `.env` (`cp .env.example .env`) for the app. The export matters because `ant apply` does not read `.env`.
4. **Provision.** With the `ant` CLI at 1.30 or later, run `ant apply agents environments`. It creates one cloud environment with pandas preinstalled and one agent (opus, a spreadsheet-analyst prompt, bash set to `always_ask`, and the `show_chart` custom tool). Their IDs go into `claude-lock.json`, which the app reads, so there is nothing to paste.
5. **Run.** Start `npm run dev` and open http://localhost:3000. The script passes `--hostname localhost` because the demo has no auth. Don't tunnel it to the public internet without adding real authentication and per-user session scoping.
6. **Verify.** Drag `sample_data/sales.csv` onto the composer, click *Summarize the attached spreadsheet*, and send. Expect a file card, then an Allow/Deny gate on the first `bash` command. Deny once with a note to watch the agent adapt, then Allow the next command. Ask *"Chart revenue by month."* and a `show_chart` card should render inline. Finally, reload mid-conversation: history, the settled gates and the sidebar title should all return.